**Q: I've been told to "give Claude less to read" to cut latency. What does that mean in practice, and can I apply it to chats already in progress?**

It covers three approaches on the Claude API. You can trim the input by removing what the task doesn't use. You can defer it, so tool definitions or instructions load only when needed. Or you can make access efficient, for example with a tool that returns just the page or fields required. All three edit `system` or `tools`, so make them between conversations and leave running chats alone; changing the tools or editing something already sent can restart the prompt cache. Each approach can also add a call or tokens elsewhere, so keep only those your eval supports.